**Q: New here. I saw `cache_control` in a Claude API example and can't tell what it belongs to. Where can I learn what it does, how long things stay cached and whether it saves money?**

`cache_control` belongs to prompt caching: it is what you use when you want the Claude API to cache a prompt. One page answers all three of your questions: `https://platform.claude.com/docs/en/build-with-claude/prompt-caching.md`. There you will find how `cache_control` is used, the cache durations (how long cached content lasts) and the pricing benefits of caching. The same page has implementation examples, which are the quickest route from the snippet you saw to working code of your own.